A production-ready app is the final step of a route through Zoom's prebuilt video UI. That last stage also covers custom layouts, edge cases, quality statistics and access to the underlying Video SDK. The middle stage involves Component Mode, event listeners, theme customization, virtual backgrounds and framework integration. Newcomers begin with the SKILL.md overview, Quick Start - Composite, a server-generated JWT, a first session and a look at the features. These stages are the Advanced, Intermediate and Beginner levels of the Zoom Video SDK UI Toolkit learning path in the Zoom plugin's `ui-toolkit/web` skill.